The `bearer` auth type of a Claude Tag Bundle credential sends fixed headers to an outside service. Its `headers` array holds 1 to 16 entries, and each one replaces a header of the same name that the session sent. An entry has a `name` of up to 128 bytes and a `value` of up to 8,192 bytes. The `value` is the whole header value, scheme included, and is never returned. In the Claude API's beta Create Bundle Credential body:

```json
"auth": {
  "type": "bearer",
  "headers": [{"name": "Authorization", "value": "Bearer sk_..."}]
}
```